Moving code from Amazon Bedrock to Anthropic's own AWS-based service involves dropping the `anthropic.` prefix from every model name. The destination, Claude Platform on AWS, identifies models by the plain first-party strings. A request for Claude Sonnet there names `claude-sonnet-5-6`, and a request for Claude Opus names `claude-opus-5-6`. Code coming from the first-party Claude API keeps its model IDs unchanged, since no provider prefix is added.